**Confidence filtering of scANVI predictions**

Confidence filtering, as shown in the scvi-tools label transfer reference of Anthropic's bio-research plugin (knowledge-work-plugins repository), splits query cells by `prediction_score`, the confidence of each scANVI cell type prediction. The example sets the threshold at 0.7. Cells scoring 0.7 or higher are high confidence, cells below it are low confidence, and the count and percentage of each group are printed.

```python
confidence_threshold = 0.7

high_conf = adata_query[adata_query.obs['prediction_score'] >= confidence_threshold].copy()
low_conf = adata_query[adata_query.obs['prediction_score'] < confidence_threshold].copy()

print(f"High confidence: {len(high_conf)} ({len(high_conf)/len(adata_query)*100:.1f}%)")
print(f"Low confidence: {len(low_conf)} ({len(low_conf)/len(adata_query)*100:.1f}%)")
```